An operations engineer at a design agency runs a nightly cleanup script against the Claude API. The script tries to remove old custom entries and counts on being refused whenever an entry still has saved revisions, treating that refusal as a safety net.

That safety net disappeared in version 0.122.0 (2026-08-27) of the Anthropic TypeScript SDK. Before that release, `client.beta.skills.delete()` refused to delete a Skill while any version of it existed. Version 0.122.0 changed the method so that it deletes the Skill together with all of its versions in one call. The engineer should add his own check before calling it if some Skills must survive, and code that cleared versions first only to get past the refusal no longer needs that step.

The return type changed as well: the method returns `BetaDeletedSkill`, where it previously returned `SkillDeleteResponse`.